**Q: We're building a tool that creates, edits and removes Zoom roles and also shows the full list. Which OAuth scopes cover that?**

According to the granular scopes reference shipped in the Zoom plugin from Anthropic's `knowledge-work-plugins` repository, five Zoom Account Roles endpoints manage the roles themselves. Their base scopes, meaning the scope strings without a suffix, are:

- Create a role: `role:write:role`
- Get role information: `role:read:role`
- Update role information: `role:update:role`
- Delete a role: `role:delete:role`
- List roles: `role:read:list_roles`

Each one is also listed with `:admin` and `:master` variants, such as `role:write:role:admin` and `role:write:role:master`. Listing roles has its own scope name, `role:read:list_roles`, which differs from the `role:read:role` scope listed for reading a single role's information.